Two developers of a gym membership app run different Linux distributions. They need a certificate authority so Claude can reach their private MCP server, and they worry that a bare `openssl` one-liner will give different results on each machine.

The manual Docker Compose install of MCP tunnels on Claude Platform (research preview), which has no setup component, avoids this by stating the extensions explicitly:

```bash
openssl req -x509 -newkey rsa:2048 -nodes \
  -keyout data/ca.key -out data/ca.crt \
  -days 3650 -subj "/CN=mcp-tunnel-ca" \
  -addext "basicConstraints=critical,CA:TRUE" \
  -addext "keyUsage=critical,keyCertSign,cRLSign" \
  -addext "subjectKeyIdentifier=hash"
```

The result is a self-signed CA with a 2048-bit RSA key, valid for 3650 days. Thanks to the three `-addext` options, it satisfies the tunnel's certificate requirements whatever defaults the distribution's `openssl.cnf` holds. The CA signs the proxy's server certificate, and `data/ca.crt` is registered in the Claude Console. OpenSSL 1.1.1 or later is needed.